`browser_state`, the content block your application returns to describe open tabs in the Claude API's browser use tool (`browser_toolset_20260801`), is a prompt-injection surface. Each tab's title and URL are supplied by the webpage, and the API renders them into text that Claude reads. The API enforces length and character limits on these values, but those limits are a minimum and do not defend against injected content. Your application should still sanitize page-supplied URLs before it fills the `tabs` array. Truncating or dropping titles that look suspicious is also worthwhile.